Creating a bundle, renaming it, and working with its credentials and domains became possible from Go on 2026-12-22, when version 2.27.0 of the Anthropic Go SDK shipped. Read-only repositories had come eight days earlier, in version 2.22.0 on 2026-12-14. All of these additions concern the same resource, Claude Tag Bundles.